# Troubleshooting: Claude tab turns fail in Manual mode after Auto mode was turned off

**Applies to:** Claude Desktop 19.28495.1 or later, deployed on an LLM gateway.

**Symptom:** You turned off **Allow Auto mode** (`autoModeEnabled` is `false`), which removes Auto mode from both tabs. Turns in the Claude tab still fail in **Manual** mode, with an error such as `401`.

**Likely cause:** Removing Auto mode doesn't end the requests for the model provider's safety review. In these versions, a Claude tab session in **Manual** mode asks the provider behind your gateway to review its shell commands and sub-agents, whatever `autoModeEnabled` says. Each request from such a session has the same parts as an Auto mode request and the same details of the session, so your gateway receives those parts in **Manual** mode too.

A refusal by the gateway or provider doesn't normally break the turn. The session usually sends the request again without asking for the review, and commands then run unreviewed. Some errors, `401` among them, make the turn fail instead.

**Fix, if the gateway or provider can't handle the review:**

1. Turn off **Server-side Auto mode checks** by setting `inferenceGatewayAutoModeServerChecks` to `false`.
2. Have each user quit and reopen Claude Desktop, because the change takes effect only then.

**What the fix costs:** With the setting off, these sessions stop asking for the review. Shell commands in **Manual** mode run with no review and, by default, with no approval prompt, which matches how earlier versions behaved.